Consider a C# job that uploads one PDF to the Claude Files API and asks questions about it every day for ten days. A one-day lifetime breaks this plan: messages sent after the file expires fail, and the expiry can't be moved later. The developer has to count forward to the final message before uploading and pick a lifetime that covers it, such as 14 days. In the Anthropic C# SDK (12.41.0 or later, no beta header), that choice goes in `ExpiresInSeconds` on `FileUploadParams`.

```csharp
FileMetadata brief = await client.Files.Upload(new FileUploadParams
{
    File = File.OpenRead("brief.pdf"),
    ExpiresInSeconds = 1209600, // 14 days
});
```